**Builder methods of `BetaManagedAgentsMcpOAuthCreateParams`**

`BetaManagedAgentsMcpOAuthCreateParams.builder()` produces the `auth` value for a new MCP OAuth credential in a Claude Managed Agents vault (Anthropic Java SDK, beta). A vault stores credentials for MCP servers. The builder takes `mcpServerUrl` for the server's address, `accessToken` for the OAuth token, `expiresAt` for the expiry and `refresh` for the refresh settings. Below, `refreshParams` is a `BetaManagedAgentsMcpOAuthRefreshParams` object.

```java
var auth = BetaManagedAgentsMcpOAuthCreateParams.builder()
    .mcpServerUrl("https://mcp.slack.com/mcp")
    .accessToken("xoxp-...")
    .expiresAt(OffsetDateTime.parse("2026-04-15T00:00:00Z"))
    .refresh(refreshParams)
    .build();
```